**As an admin, can I make our organization's value for a Claude Code setting act as an upper bound, for example `cleanupPeriodDays`, using a mod?**

Yes, a managed mod can do that through its `settings.read` hook. Claude Code 2.1.304 (October 19, 2026) changed these hooks so that they receive each settings layer and can rewrite the merged settings. Because the hook sees the layers individually and controls the merged result, a managed mod can turn the organization's setting into a ceiling. That reach includes `cleanupPeriodDays`, the value that Claude Code's retention sweep uses, so the organization's number can cap what the sweep works with.